A data analyst has moved into a software role and now needs Claude Code, but her account only offers Claude in the web, desktop and mobile apps. Her employer is on a legacy Claude Enterprise plan with **Chat** and **Chat + Claude Code** seats, and an unassigned Chat + Claude Code seat exists.

An Admin or above can move her within the existing allocation:

1. Go to Organization settings > Members.
2. Find the analyst.
3. Open the dropdown under **Tier**.
4. Select "Chat + Claude Code."

She gains Claude Code access with the change. The same dropdown works in the opposite direction: selecting "Chat" for someone on Chat + Claude Code takes away that person's Claude Code access.